`deletion_protection` is a variable in the Terraform module that deploys the Claude apps gateway on AWS ECS Fargate, found at `examples/gateway/aws/terraform` in the anthropics/claude-code repository. It defaults to `true` and applies to the RDS database and the Application Load Balancer (ALB), where it blocks accidental deletion. An operator who intends to run `terraform destroy` sets it to `false`. The variable is one of the module's guard rails, which are tuned so that accidental deletion is hard while teardown of a greenfield deployment stays easy.

```hcl
deletion_protection = false
```